Tired of approving routine actions by hand, a solo developer named Beatrix set up a tool-using verifier to step in whenever Claude Code asks for permission. The permission questions kept arriving exactly as before.

She had configured an agent hook (`type: "agent"`, which spawns an agentic verifier with tool access) on the `PermissionRequest` event. A hook is a handler that Claude Code runs at a given event, and this event doesn't support the agent type. Claude Code skips an agent hook configured there, and the permission flow proceeds unchanged.

`PermissionRequest` supports `command`, `http`, `mcp_tool`, and `prompt` hooks. To allow or deny from a hook, Beatrix has to return the event's decision object from a command, HTTP, or MCP tool hook. Rewriting her approval rules as a shell script registered with `"type": "command"` gives her a handler that can answer.